**Q: I've got the basics of Zoom's Video SDK working on Windows and I'm curious what else the sample apps show off. Is there anything for captions, or for letting people check their camera before they join?**

Yes to both. The Zoom plugin's Video SDK Windows samples reference lists five samples under "Advanced Features". `VSDK_TranscriptionAndTranslation` shows live captions, and `VSDK_PreviewCameraAndMicrophone` shows a device preview before joining. The other three are `VSDK_ServiceQuality` for network quality statistics, `VSDK_MultiStreamVideo` for multiple video streams, and `VSDK_ShareScreenPreprocessorDemo` for custom share processing. The Zoom plugin is a Claude plugin for planning, building and debugging Zoom integrations, found in the partner-built folder of the anthropics/knowledge-work-plugins repository.